**My usual shell exports a proxy and some `ANTHROPIC_` variables. OK to recreate the self-hosted Claude Managed Agents container from there after adding our CA?**

Use a different terminal. After mounting a private certificate authority's `ca.pem` in a Docker Compose install and setting `SSL_CERT_FILE=/etc/cma-server/ca.pem` in `.env`, the recreate step must run where no `ANTHROPIC_`, `CMA_`, `SSL_CERT_`, or proxy variables are set:

```bash
docker compose up -d --force-recreate cma-server
```

Match how the stack was started, too. If it came up with a `COMPOSE_FILE` value, use the same value, and if it came up with `-f` options, pass the same options. Once that's done, you can allow the Model Context Protocol (MCP) host whose certificate your authority signed and apply that change.